**Not eligible, and no spillover**

Two data-handling points apply when the Claude API holds a conversation between turns so that a client can send only new messages. First, this way of calling `/v1/messages` falls outside zero data retention, usually shortened to ZDR. Second, adopting it leaves the organization's use of other ZDR eligible features as it was. Both points describe message threads, the beta Messages API feature that a request uses by adding `thread` and the `message-threads-2026-08-12` header.